**Dropping replayed deltas chopped the start off my saved text**

*I filter out every delta with `"replayed": true` as soon as it arrives, and I keep one buffer map keyed by `index` for the whole turn. Stored blocks come out garbled. Claude API, Resumable Messages beta.*

Two bugs are at work. The first is the filter. Build blocks from every delta, replayed ones included, because the resuming stream resends the incomplete block from its start. A replayed "An ind" plus a new "ex speeds up" gives "An index speeds up". Skipping replayed deltas is for your display only, when that output was already shown.

The second is the shared map. Each streamed response of a turn starts at `index` 0, so indexes from different responses collide. Build each response's blocks separately, with fresh buffers.